Keeping a subagent away from a whole MCP server in the TypeScript Agent SDK takes a single pattern, not a list of that server's tools. For a server named `tickets`, either `mcp__tickets` or `mcp__tickets__*` strips all of its tools, while `mcp__*` strips MCP tools from all servers at once. These patterns sit alongside ordinary tool names in the `disallowedTools` array of the subagent's `AgentDefinition`, the type that configures a subagent in code.

```typescript
const agent: AgentDefinition = {
  description: "Use for explaining code",
  prompt: "You explain code.",
  disallowedTools: ["mcp__tickets__*"]
};
```